Mei manages assets for a family-owned property company. After a document review she needs to record which findings she accepts and which need another look. Then her partner wants something to read, her analyst wants rows and columns, and her attorney wants to see the original wording marked up.

CREparser Deal Review, a commercial real estate connector in the Claude marketplace, has a two-step finish that suits this. According to its listing, the user approves or flags each item, so the judgment on every finding stays with Mei. She then exports the result in one of three forms: a PDF report, a spreadsheet or the highlighted source. The PDF report would go to her partner, the spreadsheet to her analyst, and the highlighted source to the attorney.